An eligible organization can run Claude's most capable models, Claude Fable 5.2 among them, without Anthropic keeping its prompts and responses. The encrypted safety record of that traffic, called Sealed Safety Data, lands in storage the organization itself owns. This form of Zero Data Retention (ZDR) is named Enterprise Frontier Safeguards, abbreviated EFS. It is still in beta, and the organization's agreement with Anthropic governs its availability.